**A help desk agent that uses three tools out of a long list**

One ticket asks a help desk agent to reset a password, and the next asks about a shipment. The application behind it has a long list of tools, yet each ticket touches only two or three. Putting every definition in the context window spends space on tools that the request will never call. The Claude API addresses this pattern by letting Claude find the relevant tools dynamically, through a server-side feature named the tool search tool.